`await r.read()` is what `r.content` turns into when an async client's `.with_raw_response` code moves from 0.x to 1.x of the `anthropic` Python SDK. The result `r` is now an `AsyncAPIResponse`, whose methods `parse()`, `json()`, `text()` and `read()` are all coroutines. The three 0.x expressions convert as shown here, and the change is breaking.

| 0.x | 1.x async |
|---|---|
| `r.parse()` | `await r.parse()` |
| `r.text` | `await r.text()` |
| `r.content` | `await r.read()` |